After a server reboot, a fitness studio's agent texted some members the same class reminder twice. Its client tracked handled events only in memory.

With Claude Managed Agents async tools (`async_tools={"type": "enabled"}` at creation), a call can wait on you while the session is `running`, so the latest idle might not list it. A reconnecting client finds such calls in the history and keeps handled event IDs so none starts twice. In Python:

```python
seen: set[str] = set()
for event in client.beta.sessions.events.list(session.id):
    if event.processed_at and event.id not in seen:
        seen.add(event.id)
        handle_event(event)  # your own code
```

A restart empties `seen`, and the history also lists answered calls, so check your own record before starting one. For a recorded call, send its result when you have it. If the work was lost, send an error result saying that the outcome is unknown.